Keeping context intact while one workflow moves between a spreadsheet and a slide deck is something Anthropic says its products can do in combination. According to the company's article of April 29, 2026, the combination consists of Claude for Excel and Claude for PowerPoint paired with the desktop agent Claude Cowork.